A developer at a music-licensing startup pastes an unreleased product's roadmap into her standing account-wide directions for Claude, to avoid retyping it. She assumes the company's own key protects that text as it does her chats.

It doesn't. On Claude Enterprise with a customer-managed encryption key (CMEK), Cowork **Global instructions** and the **Instructions for Claude** section of Personal preferences stay under Anthropic's key. They are set at the account level and shared across every organization the user belongs to. Account data for the organization's users is also encrypted with Anthropic's key, including names, email addresses, profile pictures and device names.

To get the roadmap under the startup's key, she can put it in a chat or add it as a chat or project attachment, all of which CMEK encrypts. The account-level fields can hold general preferences, such as tone.